Before choosing a backend language, the founders of a language-learning startup list one hard requirement: when Claude looks up vocabulary through their own functions, learners must see the reply forming piece by piece. The candidates are Ruby, Go, PHP and Rust.

The feature to check is streaming in the Claude SDK tool runner, the beta helper that runs tools and loops through requests automatically. Support depends on the SDK:

| SDK | How streaming starts |
| --- | --- |
| Python | `stream=True` |
| TypeScript | `stream: true` |
| C# | `runner.Streaming()` |
| Go | `NewToolRunnerStreaming` with `runner.AllStreaming(ctx)` |
| Java | `runner.streaming()` |
| Ruby | `runner.each_streaming` |
| PHP | Not currently available with the tool runner |
| Rust | No tool runner at all |

Ruby and Go meet the requirement. PHP offers a tool runner, but it cannot currently stream. With Rust, the team would write the manual tool-use loop themselves.